**IAM action checks and Claude Console pages on AWS**

IAM action checks decide what a principal may do on Claude Platform on AWS, but they do not apply to every Claude Console page. Some pages bypass them. There, a signed-in principal can see usage, cost and rate limits for the whole organization, whatever its IAM policies allow. This holds for either Claude Console role, Developer or Admin, so assigning the Developer role does not hide those organization-wide figures.